A developer named Tobias is building a timeline of how his company took over employees' personal accounts on its domains. His script joins every step on the claim's ID, and it crashes with a missing key on the very first event in the story.

That first event is `domain_claim_initiated` in the Compliance API feed at `GET /v1/compliance/activities`. It records that a domain capture claim was initiated over personal accounts on verified domains. Its schema lists only `type`, `actor`, `id`, `created_at`, `organization_id` and `organization_uuid`, and there is no `domain_claim_id` field on it. The related activities `domain_claim_cancelled` and `domain_claim_deadline_updated` do carry `domain_claim_id`.

Tobias fixes the script by not expecting a claim ID on the initiation record. He reads `actor` to see who started the claim and `created_at`, when present, to place the event on his timeline.